An engineer at a logistics company runs several Claude-based tools: a route explainer, a customs paperwork helper and a support bot. He wants refused requests retried on a different model without writing retry code, and first he needs to know which of his tools run on a model that allows it.

Server-side fallback, a beta feature in which the Claude API retries a refused request on another model and returns one response, supports these ten models:

- `claude-fable-5-2`, `claude-fable-5-1` and `claude-fable-5`
- `claude-mythos-5-2` and `claude-mythos-5-1`
- `claude-opus-5-6`, `claude-opus-5-5` and `claude-opus-5`
- `claude-sonnet-5-6` and `claude-sonnet-5-5`

His route explainer on `claude-opus-5-5` and his support bot on `claude-sonnet-5-6` both appear in the list. He checks the paperwork helper's model ID the same way, then sends the beta header `server-side-fallback-2026-07-01` on the Claude API or on Claude Models on Google Cloud (Anthropic managed).